**Which brand materials get fully retrieved**

A ranked score above 0.5 is one way for a brand document or transcript to be retrieved and analyzed in full, but lower-scoring items can also get in. Official documentation in the AUTHORITATIVE category always goes through, whatever it scored. Each category is represented by at least one item where one is available, even if that means overriding the threshold, and each platform likewise gets at least one where available. The resulting set of the top 5-15 sources is the deep-fetch list produced by triage in discover-brand, a skill in Tribe AI's Brand Voice plugin for Claude Cowork.